Values such as `notes/todo.md`, `/notes//todo.md` and `/notes/../todo.md` are not valid when renaming a memory in a memory store on Amazon Bedrock. The first lacks the leading `/`, the second has an empty segment, and the third uses `..`, which is disallowed as a segment along with `.`. A path with more than 20 segments is also invalid, since the allowed range is 1 to 20, and letter case counts as part of the path. These rules govern the `path` body parameter of the beta Update a Memory endpoint in the Claude API.